**A follow-up message lands in a different trace**

Picture a chat application that handles each user message under a new root trace and forwards it to the same Claude Managed Agents session. The session's OpenTelemetry spans are then divided among several traces, and looking one up by trace ID shows just a portion of the work. Turning on multiagent orchestration adds another dimension, since the session can then have several threads. Session-level IDs solve both problems: `gen_ai.conversation.id` holds the thread ID, and `anthropic.session.id` gathers all threads across traces.